**Service accounts for an org, Anthropic TS SDK. Method list and endpoints?**

They are in beta under `client.beta.organization.serviceAccounts`. These four methods return a `BetaServiceAccount`:

- `create({ ...params })` sends POST /v1/organizations/service_accounts.
- `retrieve(serviceAccountID, { ...params })` sends GET /v1/organizations/service_accounts/{service_account_id}.
- `update(serviceAccountID, { ...params })` sends POST /v1/organizations/service_accounts/{service_account_id}.
- `archive(serviceAccountID, { ...params })` sends POST /v1/organizations/service_accounts/{service_account_id}/archive.

Listing is `list({ ...params })`, which sends GET /v1/organizations/service_accounts and returns a `BetaServiceAccountsPageCursor`.

The SDK property is camelCase (`serviceAccounts`) while the URL segment is snake_case (`service_accounts`). Updating uses POST on the account's own path, and archiving uses POST on the `/archive` subpath.

```ts
const account = await client.beta.organization.serviceAccounts.create({ ...params });
const page = await client.beta.organization.serviceAccounts.list({ ...params });
```